# Code review: a read-only tool for a STDIO MCP server in Ruby

The pull request adds a tool to a Model Context Protocol (MCP) server built with the Ruby MCP SDK (the `mcp` gem). The server talks over STDIO, the tool only reads from an outside weather API, and it declares an output schema, which describes the structured content that it returns. Two of the submitted lines:

```ruby
annotations(read_only_hint: true)
puts "Processing request"
```

**Comment 1: remove `puts`.** It writes to stdout by default, as does `print`. On STDIO, that corrupts the JSON-RPC messages and breaks the server. Please log to stderr or to a file through a logging library:

```ruby
require "logger"
logger = Logger.new($stderr)
logger.info("Processing request")
```

**Comment 2: set every hint.** The gem sends four annotation hints whether or not you list them, and its defaults (destructive, not idempotent) are meant for a tool that writes. Spell out all four:

```ruby
annotations(
  read_only_hint: true,
  destructive_hint: false,
  idempotent_hint: true,
  open_world_hint: true
)
```

**Comment 3: mark failures as errors.** When the API request fails, the branch currently hands back a bare text result. A tool with an output schema must return structured content that conforms to it, and bare text does not. Error results are exempt from output schema validation, so the failure path needs one. In the Ruby SDK that means passing `error: true`:

```ruby
def error_response(text)
  MCP::Tool::Response.new([{ type: "text", text: text }], error: true)
end
```